**`updated_at` on `BetaGoogleManagedProjectDataControls`**

`updated_at` is the RFC 3339 time when an update last changed a control, or when a region's status last changed, in a Google Cloud project's encryption key and storage bucket settings for Claude on Google Cloud's Agent Platform. The Claude API returns it from a beta endpoint. Three events do not count: a region that starts or stops reading `suspended`, a change to `last_checked_at` alone, and the removal of a retired entry.